Every user in a Claude Enterprise organization can see the category names and codes that get attached to projects for spend reporting. An owner who creates a category called `client_matter`, or an editor who types a free-form code for a project, is writing text that the whole organization can read. These categories and codes are the tag names and values of project tags, which are in beta on Claude Enterprise plans, and Anthropic advises leaving sensitive information out of both.